A museum's exhibit-planning agent finishes with one gallery before starting on the next. Its developer wants the conversation summarized at those natural breaks, not whenever a token count happens to be crossed.

The tool runner in the Claude TypeScript and Ruby SDKs has a method for choosing the moment of compaction, which means summarizing the conversation. In TypeScript, call it on the runner created by `client.beta.messages.toolRunner`:

```typescript
runner.compactBeforeNextTurn();
```

In Ruby, call it on the runner from `client.beta.messages.tool_runner`:

```ruby
runner.compact_before_next_turn
```

These methods are the manual alternative to an automatic token trigger, which uses a `compact_20260112` edit with a threshold of at least 50,000 tokens. The older `compactionControl` and `compaction_control:` options are removed in the SDK versions for Claude API version `2026-10-21`.